A crossword publisher is moving its clue-checking assistant from TypeScript to Python. The old code handed the entire list of dictionary tools to one conversion function, and the developer copied that pattern line for line. A reviewer marks the call as wrong.

The function is the client-side helper that converts Model Context Protocol (MCP) tools for the Anthropic SDK's tool runner, which executes tools automatically. Its arguments differ by language. Python's `async_mcp_tool(tool, mcp_client)` takes a single tool, so the list is built with a comprehension:

```python
tools_result = await mcp_client.list_tools()
tools = [async_mcp_tool(tool, mcp_client) for tool in tools_result.tools]
```

C# is the other exception, since `BetaMcp.ListToolsAsync(mcpClient)` takes only the client. The remaining languages take the tools plus a client or session:

- TypeScript: `mcpTools(tools, mcpClient)`
- Go: `mcp.NewBetaTools(tools, session)`
- Java: `BetaMcp.mcpTools(tools, mcpClient)`
- PHP: `BetaMcp::tools($tools, $mcp)`
- Ruby: `Anthropic::Mcp.tools(tools, mcp_client)`